**`tool_choice` and the fallback credit retry**

One request field, `tool_choice`, affects a fallback credit retry in three ways. Fallback credit is the Claude Platform beta (`fallback-credit-2026-07-01`) in which a refusal's token is redeemed by retrying on a fallback model.

First, `tool_choice` is part of the match. The retry has to agree with the refused request in fields, messages and betas, and the error names `tool_choice` and `thinking` as examples:

```text
fallback_credit_token: request body (including render-shaping fields such as tool_choice/thinking) does not match the original refused request
```

A developer who loosens `tool_choice` on the retry must restore the original value or retry without the token.

Second, its value decides which retry form is open. A token travels either with the original body or with the refusal's assistant content appended, which continues the partial response. The values `any` and `tool` force a tool and close the second form:

```text
fallback_credit_token: the appended-assistant retry form is not available for requests with a forced tool_choice; resend the original request body (without the appended assistant message) to redeem this token.
```

Sending the request again without the assistant message is the fix.

Third, it can collide with server tools. If server tools ran before the refusal, the token demands continuation: `fallback_credit_token: this token must be redeemed by continuing the partial response (append the assistant content from the refusal)`. A forced tool forbids exactly that form. A request with both properties therefore has a token that can't be redeemed, and the same holds when an output format takes the place of the forced tool. Discard the token once both forms are rejected. A retry without it runs those server tools again and bills them again, so the application shows the cost or the error to its caller.